**Which systems feed a Claude for Manufacturing quote**

An intake form and some pasted cost figures are enough to build a quote on the plant's own template, with nothing connected. Connections add more data: CAM-derived hours come from Autodesk Fusion, shop load from a planning export, and earlier quotes and templates from Microsoft 365. Purchase prices, standard cost and the actual cost of closed work orders come from NetSuite, Infor M3 or any other ERP mapped into the dataset. These are the terms in the compatibility field of `quote-build`, the quoting skill of the Claude for Manufacturing plugin, which begins "Requires none."